A regulatory associate supports two programs, one for a medical device and one for a drug. Both have draft study plans, and she needs to note which kind of early conversation with the FDA each team should schedule.

The clinical-trial-protocol-skill, published in the GitHub repository anthropics/life-sciences, generates protocols for both kinds of intervention and names the meeting for each. According to the skill, an FDA Pre-Submission meeting is required before proceeding with a clinical study. For devices, that meeting is a Q-Submission. For drugs, it is a Pre-IND meeting. The associate would therefore list a Q-Submission for the device program and a Pre-IND meeting for the drug program. The skill's disclaimer adds that the preliminary protocol it generates cannot stand in for this meeting.